**`.claude/settings.json` and `.claude/skills/` for repository plugins**

`.claude/settings.json` and `.claude/skills/` are the two places through which a repository shares a plugin with people who use Claude Code. You can list the plugin under `enabledPlugins` in the project's `.claude/settings.json`, or you can put the plugin itself under the project's `.claude/skills/` directory. A project's `.claude/plugins/` directory is not an option, because Claude Code doesn't scan it.

```json
{
  "enabledPlugins": {
    "<name>@<marketplace>": true
  }
}
```